The evaluation form of `classify_support_request()` in Anthropic's Python ticket routing example has a wider interface than the deployed form. Its second argument, `actual_intent`, is the known label taken from a test case. Its result has four values instead of two: the summary and intent extracted from Claude's reply, `correct` for whether the predicted intent matched, and `usage` for the Claude API call's token statistics.

```python
# Deployed version
summary, intent = classify_support_request(ticket_contents)

# Evaluation version
summary, intent, correct, usage = classify_support_request(
    ticket_contents, actual_intent
)
```